**Creating a custom slash command for the Claude Agent SDK**

To give users a shorthand that expands into a full prompt, write a markdown file in two parts. At the top goes frontmatter containing a name field and a description field. Below it goes the prompt that the shorthand should expand into, optionally including arguments passed in the query. Saving that file under `.claude/commands/`, as in `.claude/commands/slash-command-test.md`, defines a custom slash command for a Claude Agent SDK agent.